`bootstrapUrl`, the value that points Claude Desktop at Claude for Government, determines where the other Windows policy values go: all of them should be kept in the same registry hive as it. The reason is that once any value exists under `HKLM\SOFTWARE\Policies\Claude`, the app ignores `HKEY_CURRENT_USER` entirely. For example, with `bootstrapUrl` in the machine hive, a `deploymentMode` value placed under `HKEY_CURRENT_USER` is not read.